# Reference comparison: delivering plugins and MCP servers in Claude Code, September 2026

Two consecutive Claude Code releases, 2.1.259 (September 2, 2026) and 2.1.260 (September 3, 2026), touched each stage of extending Claude: checking a plugin, reloading it, and distributing extensions to an organization.

| Stage | What was added or changed | Version | Condition to remember |
|---|---|---|---|
| Check a plugin | `claude plugin validate --json` | 2.1.259 | The output is a machine-readable validation report |
| Reload plugins | `/reload-plugins` in headless sessions | 2.1.260 | It appears in the Claude Code Desktop and SDK command lists |
| Provide MCP servers | `managedMcpServers` managed setting | 2.1.259 | HTTP/SSE servers; entries naming a command to run are skipped |
| Set Claude Desktop plugin policy | `userPluginMarketplacesEnabled`, `userPluginUploadsEnabled` | 2.1.260 | Supported in the Claude apps gateway's `desktop` policy blocks |
| Send organization plugin settings | `orgPluginSettings` in list form | 2.1.260 | Read by Claude Desktop 1.15200.0 and later |

Several rows need a further note. An entry in `managedMcpServers` uses the same shape as an entry in `.mcp.json`, and the servers that it lists reach every user in the organization. The two `userPlugin…` keys were among the newer Claude Desktop keys that the Claude apps gateway learned to support, not the complete list. Desktops older than 1.15200.0 ignore the list form of `orgPluginSettings` that the gateway began sending.

Headless sessions, meaning those run with `-p` or through the Agent SDK, gained a second command in 2.1.260. The `/advisor` command received a text form for the desktop app, Remote Control and other headless sessions, with three variants:

```text
/advisor
/advisor <model>
/advisor off
```